Halfway through an architecture diagram for a mobile game studio's player-support agents, a developer got stuck on the arrows. The agents run on the studio's self-hosted Claude Managed Agents server, and he had been guessing at outbound traffic by watching firewall logs. He was also unsure whom to draw connecting inward.

Both questions belong to one guide, "Data and access in self-hosted Claude Managed Agents" (https://platform.claude.com/docs/en/managed-agents/self-hosted-data-and-access). It describes what leaves your network and who can reach the server, so he can draw the diagram from the described behavior instead of from inference.

One outbound arrow comes from risk detection, the feature in which Claude reviews agent sessions daily for risky behavior. If the studio turns it on, each check sends the content of every session that it reviews to the studio's inference provider. That content includes any credential that appears in a tool result.